A hiking-guide app has an agent refresh several hundred trail descriptions, and its developer goes hunting for a "list jobs" URL to poll for progress. Claude Managed Agents (beta) has no endpoint that lists dynamic workflow runs, the jobs an agent starts for work with many pieces. Progress arrives as session events, so the client needs two SDK calls on one session. One reads events and the other posts them. In Python:

```python
with client.beta.sessions.events.stream(session.id) as stream:
    client.beta.sessions.events.send(
        session.id,
        events=[{"type": "user.message", "content": [{"type": "text", "text": task}]}],
    )
    for event in stream:
        print(event.type)
```

The order is fixed: `client.beta.sessions.events.stream` opens first, and the task goes out afterward through `client.beta.sessions.events.send`. That same `send` call later carries custom tool results. The SDK adds the `managed-agents-2026-04-01` beta header to both calls automatically.